**Gray text in an empty Claude Code prompt box**

Gray text that shows up in the prompt box of Claude Desktop's Code tab once Claude finishes answering is a prompt suggestion. Producing it takes a brief background request based on the conversation so far, which Claude Code counts against plan usage limits or API costs. The text appears only under two conditions at once: nothing is typed in the box, and no file is attached to it. Typing or attaching something means the suggested next prompt is no longer shown.